# Troubleshooting: no file name on a failed Claude project document access

**Applies to:** the Claude Compliance API activity feed, `GET /v1/compliance/activities`.

**Symptom.** A report built on `claude_project_document_access_failed` activities shows an empty file name column, and some rows also have no document ID. This activity type records that an attempt to access a document in a Claude project failed.

**Why the name is empty.** The `filename` field on this activity is deprecated and no longer populated. An empty value is expected.

**Why the document ID is sometimes missing.** `claude_project_document_id` is optional and nullable on this activity. It is absent when the failed request did not carry a well-formed document identifier. The `claude_project_id` field, which identifies the project that the request targeted, is not optional.

**Resolution.**

1. Remove `filename` from the report logic for this activity type.
2. Check whether `claude_project_document_id` is present on the activity.
3. Where it is present, resolve the document's name through the Compliance API project documents endpoint.
4. Where it is absent, the activity has no document ID to resolve, so label the row with `claude_project_id`.

**A related mistake.** A lookup can go wrong if the two identifiers are swapped, because both are tagged IDs (IDs whose prefix marks the kind of object) and they begin alike. A project ID looks like "claude_proj_01HX...", and a project document ID looks like "claude_proj_doc_01HX...". A test for the prefix `claude_proj_` matches both forms, so code that tells them apart by prefix should test for `claude_proj_doc_` first. Reading each value from its own named field avoids the ambiguity.